**Briefing: the Middesk plugin in the Claude plugin marketplace**

Middesk is one of the plugins listed in the Claude plugin marketplace on claude.com. Its listing summarizes the plugin in one line: "Business verification, orders, and instant risk signals from Middesk, via Middesk's hosted MCP server." MCP stands for Model Context Protocol, and the server in this case is one that Middesk hosts. The page carries an Add to Claude link.

Three items appear under the heading "What's included". The first is a connector, itself named Middesk, which connects to the hosted server at mcp.middesk.com. The other two are components named lookup and verify.

The lookup component works with businesses that are in the user's own Middesk account. According to the listing, it finds those businesses and reports on them, and it does so in two stages. It first searches, and the search can use a name, a tag, or an external ID. It then gives full detail on whichever business the user means. That detail includes the business's status, its addresses, its formation and its review.

A reader deciding what the plugin covers can therefore keep three points in mind: the services on offer are verification, orders and instant risk signals; they arrive through mcp.middesk.com; and reports on businesses in an account come from lookup.